`between_tools` is a value for the thinking type in Claude API requests, and its fate depends on the model.

```text
thinking: {"type": "between_tools"}
```

Sent to Claude Sonnet 5.5, this setting turns thinking off. Sent to Claude Sonnet 5.6, it returns a 400 error, because that model runs every request with adaptive thinking. The error message opens with this sentence:

```text
"thinking.type.between_tools" is not supported for this model.
```